A developer at a group of companies writes a script that loops over a spreadsheet of organization identifiers and fetches each one's Claude configuration. Most calls work, but two come back with 404.

The script calls "Get effective organization settings" in the Compliance API:

```
GET /v1/compliance/organizations/{organization_id}/settings
```

This endpoint takes a single path parameter, `organization_id`, which is the organization's UUID. The request also carries the `anthropic-version` header, and the `x-api-key` header is listed as optional.

A 404 has two causes here: the organization is unknown, or it lies outside the organization hierarchy of the API key being used. Since both cases return the same status, the developer should check that each UUID in the spreadsheet is correct and that the organization belongs to the key's hierarchy.